Each morning Lucas, a data analyst, reruns a Python script to keep working on a report with Claude, and each time Claude starts with no knowledge of yesterday's exchange. He has been pasting the old transcript into the prompt.

In the Python Agent SDK, `query()` starts a new conversation on each call unless `ClaudeAgentOptions` says otherwise. Setting `continue_conversation=True` (default `False`) continues the most recent conversation. When Lucas needs a particular session rather than the latest, he passes its session ID to `resume` (default `None`).

```python
import asyncio
from claude_agent_sdk import query, ClaudeAgentOptions


async def main():
    options = ClaudeAgentOptions(continue_conversation=True)
    async for message in query(prompt="Draft the next chart", options=options):
        print(message)


asyncio.run(main())
```

For an older report, he builds the options as `ClaudeAgentOptions(resume=saved_id)`, where `saved_id` is the session ID string he stored earlier.